**`desktop_session_title_set` OpenTelemetry event**

`desktop_session_title_set` was the event through which Claude Desktop v1.44121.1 (2026-09-02) added conversation titles to the OpenTelemetry export in third-party (3P) deployments. It carried each Cowork and Code session's title plus the Claude Code session ID to join on. The app sent it when `otlpDesktopLogLevel` was `info` or lower. The title text was included only when `otlpContentCapture` included `userPrompts`.